Claude Sonnet 5.5 refuses the `"disabled"` thinking type, and the Claude API's 400 `invalid_request_error` spells out both the replacement and its behavior:

```text
To turn thinking off on this model, send "thinking": {"type": "between_tools"} instead of {"type": "disabled"}. The model does not think before responding. The short updates it writes between tool calls come back as thinking blocks.
```

Follow it by sending `{"type": "between_tools"}`, and keep effort at `high` or below, since that is the limit for this model with thinking off.